The Attentive MCP server, which connects an Attentive account to Claude and other AI assistants, instructs those assistants to request the user's confirmation before certain actions. According to its Claude marketplace listing, three kinds of action call for this request: creating or changing content, scheduling sends, and changing live programs. The confirmation step takes the form of an instruction that the server gives to the assistant.